**Two Kinds of Monitoring in Firetiger: `/firetiger:create-agent` and `/firetiger:monitor-deploy` Compared**

The Firetiger plugin for Claude Code, found in the Claude plugin marketplace, links the editor to Firetiger's platform, which is powered by MCP (Model Context Protocol). Its listing says users can monitor applications, investigate production issues and query telemetry data from the editor they already work in. Two of the plugin's commands set agents to watch a system, and they differ in scope, in how they start and in how long they watch.

| | `/firetiger:create-agent` | `/firetiger:monitor-deploy` |
|---|---|---|
| Subject | Any part of a system | A deployment |
| How it starts | A goal written in plain English | A comment of @firetiger on a pull request (PR) |
| Duration | Always on | From 10 minutes to 72 hours after the deploy |

With `/firetiger:create-agent`, the developer states an objective and the command produces an autonomous monitoring agent for it. "Watch for authentication failures" is one kind of goal; the listing words it as "watch for authentication failures" and pairs it with a second example, "monitor API routes for errors and slow responses." Neither sample goal refers to a particular release.

By contrast, `/firetiger:monitor-deploy` is tied to the pull request. It tracks a deployment by commenting @firetiger on the PR. The agent then monitors health during a window that runs from 10 minutes to 72 hours post-deploy, and it reports any issues directly on that PR.

A standing concern such as failed logins matches the first command. A question about the health of a change that just shipped matches the second.